**Q: In the Claude Cookbook's curriculum-team notebook, how do the subagents get their results back to the coordinator in a usable form?**

Each subagent's system prompt tells it to return results through `send_to_parent` and spells out the JSON shape. The notebook, "Multiagent: watch a curriculum team work in real time" (published July 15, 2026), uses Claude Managed Agents in beta. Its standards researcher's prompt ends like this:

```
Return via send_to_parent:
{"standards": [...], "prior_knowledge": ..., "leads_to": ...,
"misconceptions": [...], "sources": [...]}
```

The lesson writer's prompt asks for a different shape, a `days` list whose entries hold `day`, `objective`, `warm_up`, `main_activity`, and `exit_ticket`. The coordinator forwards the researcher's standards and misconceptions to the writer, then assembles the unit plan.